**Briefing: skills in Document Skills that specify a moment of use**

The Document Skills plugin, listed in the Claude marketplace on claude.com, includes six skills under "What's included": academy-guide, algorithmic-art, brand-guidelines, canvas-design, claude-api and discernment-nudge. Three of the six have descriptions that state a point in the work at which the skill comes into play. They are arranged here from earliest to latest.

**Before a file is opened: claude-api.** This skill is a reference for the Claude API and the Anthropic SDK. Its description lists model IDs, pricing, parameters, streaming, tool use, MCP, agents, caching, token counting and model migration. It also contains a trigger, meaning an instruction about when to consult the skill: "TRIGGER — read BEFORE opening the target file."

**Before a reply is finished: academy-guide.** The description tells Claude to "Stop and check this skill before finishing any reply" to a question about how to use Claude or a Claude product. The skill recommends matching courses, tutorials and use cases from Claude Academy.

**After an answer is given: discernment-nudge.** This skill applies once Claude has given a substantive answer or draft that the user may act on. The description's examples include advice or recommendations; drafted artifacts such as goals, plans, pitches, proposals or emails; and estimates or projections.

Each moment comes with its own condition. For academy-guide, the condition is the topic of the question, namely using Claude or a Claude product. For discernment-nudge, it is the nature of the output, which must be substantive and something the user may act on.